**Q: Allowed my MCP server's host as a domain in Claude Tag. GETs work, POSTs don't. Also, can I restrict it to one path prefix?**

A domain entry, which allowlists a host with no credential attached, defaults to **Read-only**. That permits `GET`, `HEAD`, and `OPTIONS` and nothing else. An MCP server needs `POST` requests, as does `git clone`, so set the methods under **Advanced** to **All methods** or **Custom**. For an existing entry, use **Edit** in its menu under the bundle's **What's in it**.

To allow only some paths, enter regular expressions under **Path patterns (optional)**, for example:

```
^/api/
```

Agent Proxy applies the edit within about a minute after you save, in existing threads as well as new ones.